A developer advocate at Anthropic has built a handy hook for Claude Code and wants to share it in anthropics/claude-code-playground, the GitHub repository of setups, skills and demos kept by Anthropic's DevRel team. He faces an empty editor and is unsure how to begin or where the files belong.

Three requirements in the repository's `CLAUDE.md`, its instruction file for Claude, apply to each new entry, meaning each shared setup, skill or demo:

1. The entry starts from `_template/README.md`.
2. It must satisfy every item in `_template/PREFLIGHT.md`.
3. It goes in its own folder under the matching directory, which is found in the directory map in `README.md`.

He begins with the template, looks up the matching directory in the map, creates one folder there for his hook, and checks the entry against every item in `_template/PREFLIGHT.md`.